Kenji teaches an evening course on automation and needs realistic cases of AI agents working one after another, so that his students can see what a good chain of steps looks like.

Anthropic lists several in "Common workflow patterns for AI agents—and when to use them", published March 5, 2026. It says sequential workflows, which execute tasks in a predetermined order, work well when each step involves genuinely different work. Its examples are:

- Generating marketing copy, then translating it into multiple languages
- Extracting data from documents, validating it against a schema, and loading it into a database
- Content moderation pipelines that extract content, classify it, apply moderation rules, then route it appropriately

Kenji can ask his class to name the different job done at each stage, since that difference is the condition Anthropic attaches to these examples.